# The `anthropic.environment.work` span in self-hosted sandboxes

In a self-hosted sandbox, two Anthropic SDK helpers claim work items: the environment worker and the work poller. Their activity appears in an OpenTelemetry trace as `anthropic.environment.work` spans, one for every work item.

**Extent.** The span opens when a poll returns the work item and closes when the handling of that item ends. A worker that handles five work items therefore produces five of these spans.

**Who emits it.** The span comes from the CLI (`ant`) and from the Anthropic SDK in three languages: Python, TypeScript, and Go. Its OpenTelemetry span kind is `INTERNAL`.

**What sits above it.** The parent is whichever span is current in the application at the moment the environment worker or the work poller gets the work item. When the application has no current span at that moment, the work span has no parent. The CLI command `ant beta:worker poll` is a fixed case, because the span that it emits is a root span.

**What sits below it.** Two kinds of spans nest under the work span:

- the spans for the requests that the environment worker sends while it handles the work item
- one tool span for each tool that the environment worker runs for the work item

Suppose a Python application starts its own span, and the environment worker gets a work item while that span is current. The worker runs two tools and sends three requests before it finishes. The trace shows the application's span as the parent of one `anthropic.environment.work` span, and that work span has five children: two tool spans and three request spans.